Moving a key fact from the edge of a long context window to its middle cut language model accuracy by more than 30% in one experiment, while the best results came with the fact at the very start or very end. That experiment was run in 2023 by researchers at Stanford, who varied the position of the fact within the context. For people writing long prompts for Claude, it is evidence that where information sits affects whether a large language model uses it.